**Q: I set `max_turns` on a one-off `query()` call in the Python Claude Agent SDK. I get the result message when the limit hits, and then my script crashes anyway. Bug?**

That's the designed behavior. With a single-shot `query()`, the Agent SDK yields the cap result and then raises. This holds for the turn cap (subtype `error_max_turns`) and the spend cap (`error_max_budget_usd`), and in TypeScript as well as Python. To continue past the error, wrap the loop in a try block:

```python
from claude_agent_sdk import ClaudeAgentOptions, ResultMessage, query

async def main():
    try:
        async for message in query(
            prompt="Summarize the open TODOs in this repo",
            options=ClaudeAgentOptions(max_turns=8),
        ):
            if isinstance(message, ResultMessage) and not message.is_error:
                print(message.result)
    except Exception as error:
        print(f"Run ended: {error}")
```